**Q: How do I wire the low-level TypeScript MCP `Server` into Express so that it can receive uploads from Claude? What order does the middleware go in?**

Host and origin validation come first, then your sign-in middleware on `/mcp`, then the handler. Anthropic's sample for the experimental `io.modelcontextprotocol/files` extension ran with `@modelcontextprotocol/server` 2.4.0:

```ts
import { createMcpHandler } from "@modelcontextprotocol/server";
import { hostHeaderValidation, originValidation } from "@modelcontextprotocol/express";
import { toNodeHandler } from "@modelcontextprotocol/node";
import express from "express";

const HOSTS = ["mcp.example.com"];
const app = express();
app.use(hostHeaderValidation(HOSTS), originValidation(HOSTS));
app.use("/mcp", signIn);
const handler = toNodeHandler(createMcpHandler(makeServer, { responseMode: "json" }));
app.all("/mcp", (req, res) => handler(req, res, req.body));
app.listen(3000);
```

`makeServer` is the function that builds and returns your `Server`. `signIn` is middleware that you write to answer missing, invalid, expired, or wrong-server tokens with a `401`.